**Q: How often does Claude Code in a terminal pick up our organization's settings, and can I see whether it did?**

Claude Code outside Claude Desktop, meaning in a terminal, an IDE, or a script, downloads your organization's settings at sign-in, at each start, and every hour while a session is open.

In a Claude Desktop third-party (Desktop 3P) deployment, usage analytics shows these downloads for each member. Anthropic records them under two conditions: the **Report desktop usage to this organization** switch is on, and the member is someone whom you allow to sign in from Claude Code. The switch is under **Organization settings > Desktop 3P > Telemetry & updates**, and usage analytics is off by default.